The SDK session tool runner for Claude Managed Agents (Python, TypeScript and Go) executes custom tool calls in your application and puts a time limit on each of them. A call gets 325 seconds. The Go SDK exposes a setting named `ToolTimeout` that changes this limit. For a client that real users depend on and whose calls run longer than the runner allows, the recommended starting point is the reference custom tool loop instead of the runner.